The team behind an incident response tool has finished a Slack sign-in flow. They hold a token and its expiry time, and they need to know how to describe these so their agent can post through Slack's tool server.

Claude Managed Agents (beta) stores this as an OAuth credential in a vault, the container for credentials to MCP servers (external servers that give an agent tools). In the Ruby SDK the `auth` hash has `type: "mcp_oauth"`, the `mcp_server_url` the credential is for, the `access_token`, an `expires_at` timestamp and a nested `refresh` hash:

```ruby
auth = {
  type: "mcp_oauth",
  mcp_server_url: "https://mcp.slack.com/mcp",
  access_token: "xoxp-...",
  expires_at: "2026-04-15T00:00:00Z",
  refresh: {
    token_endpoint: "https://slack.com/api/oauth.v2.access",
    client_id: "1234567890.0987654321",
    scope: "channels:read chat:write",
    refresh_token: "xoxe-1-...",
    token_endpoint_auth: {type: "client_secret_post", client_secret: "abc123..."}
  }
}

client.beta.vaults.credentials.create(vault.id, display_name: "Alice's Slack", auth: auth)
```

A session gets the credential by listing the vault in `vault_ids`.